After a Python developer has written a Pydantic model for the JSON that Claude should return, the remaining question is where that model goes in the request. For structured outputs, which make Claude's answer match a schema, the Anthropic Python SDK takes the class directly as a keyword argument of `client.messages.parse`. That keyword is `output_format`.

```python
from pydantic import BaseModel

client = Anthropic()


class APIResponse(BaseModel):
    status: str


response = client.messages.parse(
    model="claude-opus-5-6",
    max_tokens=1024,
    output_format=APIResponse,  # the Pydantic class itself
    messages=[
        {"role": "user", "content": "Write an API response: the upload finished."}
    ],
)
```